**A sandbox pod that stays `Terminating` on a node that isn't `Ready`**

No time limit applies to code in a `Terminating` sandbox pod when its Kubernetes node isn't `Ready`. An operator of self-hosted Claude Managed Agents who has already killed the pod's processes and still sees that status has to weigh waiting against disrupting other sessions. The disruption is that the node's other pods end, their commands can run again, and every session on the node waits for it to be repaired or deleted. When waiting isn't acceptable, the action is to power off the node's machine first and delete the node afterward.